Opting in with `model-context-window-exceeded-2025-08-26`, a beta header on the Claude API, matters only for models released before Claude 4.5. Without the header, those models reject a request with a validation error when its input tokens plus `max_tokens` add up to more than the context window, which is all the text the model can reference, including its reply. With the header, the API accepts that request and lets Claude generate. If the output reaches the window's limit, the response ends with `stop_reason: "model_context_window_exceeded"`. Claude 4.5 models and newer already behave this way without any header.